"Count, cache, and batch" is the third module in the Claude Academy course "Give Claude the right context", and it has four lessons. They are "Check a request's size and cost before you send it", "Use prompt caching for system prompts and documents", "Cache a conversation that has many turns", and "Send Claude hundreds of requests in one batch". The first lesson is the counting part, the middle two deal with caching, and the last one covers batching.